Gap tracking is part of the delegation diligence loop from Claude Academy's Claude 101 course, in which you test AI on a dataset you already understand. Every time the AI responds, compare its answer with what you know to be true and jot down any gaps. These come in two kinds. Some close once you add description, meaning clearer instructions or context, and that added information belongs in future prompts for the task. Others are legitimate limits on what the AI can do.